**Editing the `tool_addition` block that took the name `wait`**

The `tool_addition` block that defines a custom `wait` tool sits in a `system` message, so repairing the clash with the async wait tool means editing that message. In the Claude Messages API, changing it after it was sent invalidates the prompt cache from that point on, and later thinking blocks can fail the prefix check. Two more steps may apply. Add the wait tool back if a `tool_removal` block also withdrew it, and on a message thread, replay the conversation in a new create request.